Direct XML editing and unexpected errors can corrupt a PowerPoint file, so a copy named `[filename]_backup.pptx` is made before the template is touched. After that step, every input is identified, whether Excel, CSV, PDF reports, Word documents, databases or web sources. Data points are extracted, numbers are checked against their original sources, all figures are converted to the template's primary unit and currency, and calculations needing verification are noted. These steps form Phase 1, data extraction, in the pitch-deck skill of Anthropic's anthropics/financial-services repository.